The pre-request cost estimate pattern in the Claude API TypeScript SDK has three steps: count the tokens with `client.messages.countTokens`, multiply `input_tokens` by the per-token input price, and print the result.

```typescript
const countResponse = await client.messages.countTokens({
  model: "claude-opus-5-6",
  messages: messages,
  system: system,
});

const estimatedInputCost = countResponse.input_tokens * 0.000004;
console.log(`Estimated input cost: $${estimatedInputCost.toFixed(4)}`);
```

The factor `0.000004` reflects the $4 per 1M input tokens charged for `claude-opus-5-6`. The printed figure is an estimate in dollars and includes input only, so the cost of Claude's output is outside it.